# Troubleshooting: registering a Claude Tag skills repository

A Claude Tag skills repository is a GitHub repository of plugins (packages of one or more skills) that an organization registers as a plugin marketplace. These are the problems that can come up during setup.

**The menus don't match.** Registration normally runs through **Organization settings > Plugins & skills**, **Add**, **Sync from GitHub**. Where organization settings list **Policy** as a separate page, open **Plugins**, click **Add plugins**, and choose **Sync from GitHub**. Either way, select the repository, leave **Sync automatically** on, and click **Create**.

**The repository can't be selected.** Check its visibility: only private or internal repositories qualify, and a public one has to be forked into a private one. For github.com, also confirm that the organization has the GitHub connector enabled. The expected layout is that of a Claude Code plugin marketplace, with `.claude-plugin/marketplace.json` at the root naming each plugin and a folder for each plugin.

**The dialog shows `Download too large`.** After **Create**, the dialog says the repository can't be used as a plugin marketplace, and the message beneath begins with those words. By default the entire repository is downloaded as a single archive, both at creation and on each later sync, and that archive is capped at 512 MiB. The limit concerns the whole archive, so a large monorepo is rejected even if its plugins are small. Move the plugins to a smaller dedicated repository, or upload the plugin as a zip file.

**The marketplace synced, but the plugins aren't in the bundle.** An admin has to add each one from the bundle's page with **Add**, then **Plugin**. Added plugins appear in the **What's in it** table with the type **Plugin** and apply wherever that bundle applies.